**What's the right shape for a folder hierarchy from Claude?**

*I pointed `children` at `"$ref": "#"` and saw no error, so I figured nesting works.*

The missing error is misleading. The Claude API accepts a reference to the root schema outside `$defs` and `definitions`, but structured outputs don't support recursive schemas. Ask for a flat array in which each item names its parent:

```json
{
  "type": "array",
  "items": {
    "type": "object",
    "properties": {
      "name": { "type": "string" },
      "parent": { "type": ["string", "null"] }
    },
    "required": ["name", "parent"],
    "additionalProperties": false
  }
}
```

Here a `null` parent can mark a top-level folder. JSON outputs and strict tool use (`strict: true`) share the limitation, and some rules and limits differ on Claude 5.5 and earlier models.